**Questions and answers: how far to rely on the /ip-legal:portfolio register**

*Where is the register, and what does it say about its own dates?*
The `/ip-legal:portfolio` skill, in the IP Counsel plugin (`ip-legal`) of Anthropic's claude-for-legal GitHub repository, stores it at `~/.claude/plugins/config/claude-for-legal/ip-legal/portfolio.yaml`. Its header states that computed deadlines are for reference only. Before acting, they must be confirmed with the USPTO, WIPO, the relevant registry or the IP management system of record.

*Which record governs when Anaqua or CPA Global is connected?*
The connected IP management system is the authoritative source. When initialising, Claude is instructed to pull the portfolio via the integration, and the register mirrors the system without adding deadlines that the system doesn't already have.

*What happens without a connected system?*
Claude asks for a spreadsheet or export and imports whatever it contains. An asset with no registration or grant date is flagged `unknown` for deadline computation. When no file is at hand, Claude collects each asset's type, jurisdiction, number, key dates and owner interactively.

*How do `overdue`, `grace` and `lapsed` differ?*
An `overdue` deadline has passed its primary due date and is within the grace window, if one exists. The `grace` value explicitly flags the grace period, which carries a surcharge. A `lapsed` deadline went past grace with no action, leaving the asset effectively lost unless it is revivable.

*What are the remaining deadline statuses?*
There are six in total. The other three are `upcoming` for deadlines more than 90 days out, `due_soon` for unfiled ones due within 90 days, and `filed` for an action completed this cycle.